`resources/directory/read` can list a file that the host's held manifest lacks, for instance when the server added it after the host fetched the skill's entry. The manifest is the entry's `resources` list of files and digests. SEP-2640, the Model Context Protocol (MCP) Skills Extension (Final, created 2026-04-23), says that while acting under that entry the host MUST NOT read the file and MUST NOT surface it to the model as a file of the skill. An unlisted file counts as a verification failure, just like a digest mismatch.